**Code review: a retry loop around the Claude Code routine fire endpoint**

The shell script under review starts a Claude Code routine (a saved prompt, repositories, and connectors) through the experimental fire endpoint whenever an alert arrives.

```bash
for attempt in 1 2 3 4 5; do
  status=$(curl -s -o body.json -w '%{http_code}' -X POST \
    "https://api.anthropic.com/v1/claude_code/routines/$ROUTINE_ID/fire" \
    -H "Authorization: Bearer $ROUTINE_TOKEN" \
    -H "anthropic-version: 2026-10-21")
  [ "$status" = "200" ] && break
  [ "$status" = "529" ] && sleep 5
done
```

**The overload check never matches.** Status 529 is what Claude Platform returns for `overloaded_error`. This endpoint reports the same error type as 503. Test for 503, which means the service is temporarily overloaded, and retry after a short delay.

**A 500 is retried with no pause.** Status 500 `api_error` is an unexpected server error, and the right response is exponential backoff, with each wait longer than the last. If the error persists, stop looping and contact support with the request ID.

**The 429 case is missing.** Status 429 `rate_limit_error` means an hourly fire limit for the routine or the account has been reached. The response has a `Retry-After` header that indicates when the window resets. The script discards headers, so it cannot read it.

**Duplicates are possible.** The endpoint has no idempotency key, and every successful request creates a new session. If the connection drops after the server has created a session, the script sees no 200 and fires again, leaving two sessions for one alert. The same happens when the alerting system redelivers its webhook. Record which alerts have already been fired and check that record before calling.